Sana, a financial journalist, has a folder of annual reports. From some she wants only the words, as quickly as possible. From others she needs the revenue tables with rows and columns intact. A few of the reports are very long, and she is unsure which tool suits which job.

The pdf skill reference of the research agent in Anthropic's claude-agent-sdk-demos repository sorts this out in its performance tips for text extraction. It says `pdftotext -bbox-layout` is fastest for plain text extraction, so that command fits the reports where Sana wants just the words. For structured data and tables, it recommends pdfplumber, which matches her revenue tables. It also carries a warning: avoid `pypdf.extract_text()` for very large documents. That advice is conditional on size, so it applies to her longest reports.